Months can pass before a wrong drawing revision shows any effect. During that time the supplier prices the print it was sent, takes the order, builds tooling and delivers parts that match its own copy but not the one the buyer holds. Discovery comes at first article with luck, or at the customer without it. That delay is the reason Claude for Manufacturing's `supplier-quote-request` skill gives for calling the wrong-revision mistake expensive, and the skill names it as the error it exists to prevent.